**1-hour cache duration: speed after a break**

The 1-hour duration for prompt caching on the Claude API affects response time as well as price. In Anthropic's cache duration measurements, which inserted pauses before turns of a 20-issue triage job, the turn following a pause retained its warm-cache latency on this setting, meaning the latency of a request that reads its prefix from the cache. The result was reported for two models, Claude Sonnet 5 and Claude Opus 5.